# Worked example: one turn through the Stop hook on a Claude Code self-hosted runner

This example follows a cloud session in a self-hosted environment (public beta on Team and Enterprise plans) whose runner has the reference script `stop-hook-nudge.sh` installed as a `Stop` hook, which fires when Claude finishes responding.

**Checkout.** The runner uses its default init+fetch checkout, so the repository has `FETCH_HEAD` but no `origin/*` refs. It then creates the session's outcome branch, and the session starts there. Had a custom setup skipped that branch creation, HEAD could have been detached.

**The turn.** Claude makes two commits, leaves the working tree clean, and finishes without pushing.

**The hook runs.** It reads the JSON payload from stdin, finds nothing uncommitted, and counts commits on HEAD that are unreachable from `FETCH_HEAD` or any `origin` remote-tracking ref. Here `$d` is the project directory and `$base` is `FETCH_HEAD`:

```sh
git -C "$d" rev-list HEAD --not $base --remotes=origin --count
```

The same count serves clone-based checkouts and detached HEADs. With no `FETCH_HEAD` and no `origin` ref, the script would have stayed silent to avoid a false alarm on a read-only turn. The result here is 2, so it prints this to stdout:

```json
{"decision":"block","reason":"There are 2 unpushed commit(s) on the branch checked out in the project directory. Please push these changes to the remote repository."}
```

Empty output would have allowed Claude to stop.

**Two endings.** If the push succeeds, the commits survive the release of an idle session and the **Create PR** button on claude.ai/code becomes active. If it fails, no second prompt comes in that turn and the turn ends anyway. The operator then reads git's error in the session and fixes what it names.